The Hanover Park plugin for Claude is described in its Claude marketplace listing as a fast route to several kinds of work product. With their Hanover Park data easily reachable in Claude, the listing says, users can run analyses and generate investor reports, quarterly letters, slide decks and more in minutes. The listing also claims that users can surface insights for their partners that would previously take days to produce by hand.